**Lesson: what invoicing leaves unchanged during testing**

An organization has invoiced billing when Anthropic bills its API usage by invoice and the organization doesn't buy prepaid credits. If such an organization builds a Linked billing app, a Claude Platform OAuth app (in beta, subject to change, and possibly unsuitable for production) that bills linked customers, its path to launch is shorter. The testing stage, however, is the same one every app goes through.

A new app shows the status **Testing** on the OAuth apps page of the Claude Console, and both sets of testing rules hold.

*Test users.* **Who can link** reads **Test users only** and can't be changed. The approval page refuses anyone who isn't on the app's **Test users** list, and if that person returns to the app, it receives `access_denied`.

*Spend caps.* A spend cap limits what the app can bill a customer each month. During testing the cap is required, the largest allowed is $50 USD, **Continue without a limit** isn't offered, and the cap can't be removed in the Console. Testing uses real money.

Leaving this stage takes two clicks once client authentication is set up. An Admin clicks **Publish app**, a dialog box appears, and the Admin clicks the **Publish app** button inside it. The app is then live. Caps saved during testing stay in place, and customers can raise or remove them.

**Check your understanding**

*An invoiced organization's test user wants an $80 USD cap on an unpublished app. Is it allowed?* No. The $50 USD ceiling applies until the app is live, invoiced billing or not.

*A colleague who isn't a test user tries to link before publication. What happens?* The approval page refuses them.